# Before and after: Claude Code 2.1.261 and 2.1.265

Each entry below describes what a Claude Code feature did earlier, where that is recorded, and what it does after the named release.

**OpenTelemetry from Claude apps gateway sessions (2.1.265).** Before, sessions exported through the gateway's relay. After, they export directly to a collector, provided the gateway's managed settings name that collector in `OTEL_EXPORTER_OTLP_ENDPOINT`. The relay remains the route for any session lacking a named collector.

**Identity fields in telemetry (2.1.265).** Terminal sessions already carried `user.email` and `user.groups`. Claude Desktop and Cowork now include both in the telemetry they send through a Claude apps gateway.

**Remote MCP servers that need sign-in (2.1.265).** Claude Code used to register an OAuth client ahead of authentication. Registration now waits until the user actually authenticates.

**`--worktree` on large repositories (2.1.265).** Startup improved because the checkout of the new worktree runs in parallel, given git 2.32+.

**Reading another person's artifact (2.1.265).** The Artifact tool's summary now treats a page that someone else wrote as untrusted content. Instructions embedded in the page are flagged, not relayed.

**Word editing at the prompt (2.1.261).** The keys now follow Bash:

- Ctrl+W deletes back to whitespace.
- Alt+F and Alt+D stop at word end.
- Punctuation separates words.

The `keybindingFlavor` setting no longer does anything after this change.